A network link that breaks while Claude API text is still streaming in leaves two gaps in typical error handling. First, no error event arrives, so logic that inspects the API's in-stream errors has nothing to inspect. Second, the usual branch for connection failures might not catch what the SDK raises. Developers should look up the right type in the SDK error types reference and avoid assuming that Python's `anthropic.APIConnectionError` handles a mid-stream drop.